**Q: Migrating from Claude Sonnet 4.6 to Claude Sonnet 5. Will rewriting the prompt make it more accurate?**

The measured benefit for that migration was lower cost, not higher accuracy. Anthropic ran a support-desk evaluation of 44 tickets under six system prompts, each containing one pattern common in prompts written for older models. A prompt audit, which removes such patterns to suit the model you now run, cut the cost per ticket by 14% in the move from Claude Sonnet 4.6 to Claude Sonnet 5. Accuracy stayed level, and the differences that showed up for the Sonnet models were within noise. Justify the work as a way to spend less per ticket at the same quality.